**Q: Customers and products seem like similar records. Does Claude's Anrok plugin offer the same set of tools for both?**

Partly, but products have more. The Anrok plugin in the Claude marketplace has three customer tools: create_customer, get_customer and list_customers. Products have the same create, get and list pattern in create_product, get_product and list_products, plus two further tools, list_product_id_mappings and list_product_tax_categories, for a total of five. The plugin's description mentions both areas among its actions: adding a customer, and mapping a new product to the right tax category.